**Quick one: Managed Agents equivalent of `ClaudeSDKClient`?**

A session. Both entry points of the Claude Agent SDK, `async with ClaudeSDKClient(...)` and `query(...)`, map to `client.beta.sessions.create(...)` in Claude Managed Agents (beta). The CLI command is `ant beta:sessions create`, and the raw request is `POST /v1/sessions`. Creating the session is only the first step. You then talk to it through events, which are typed messages that you send and receive. In Python, given an existing `client`, `agent` and `environment`:

```python
session = client.beta.sessions.create(
    agent={"type": "agent", "id": agent.id, "version": agent.version},
    environment_id=environment.id,
)

with client.beta.sessions.events.stream(session.id) as stream:
    client.beta.sessions.events.send(
        session.id,
        events=[{"type": "user.message", "content": [{"type": "text", "text": "Hello"}]}],
    )
    for event in stream:
        if event.type == "session.status_idle":
            break
```

The session emits `session.status_idle` once the agent has nothing more to do.